A long-term Amazon Bedrock bearer token (an API key sent in place of an AWS request signature) works on two endpoints that serve Claude: `bedrock-mantle` and `bedrock-runtime`. An administrator who wants IAM users cut off from such tokens must therefore cover both, with a separate Deny statement for each. The statement for `bedrock-mantle` denies `bedrock-mantle:CallWithBearerToken` and tests `bedrock-mantle:bearerTokenType`. Its counterpart for `bedrock-runtime` uses the shorter `bedrock` prefix: it denies `bedrock:CallWithBearerToken` and tests `bedrock:bearerTokenType`.